A developer who wants to cache both tool schemas and a system prompt in the same Claude API request can do so, because prompt caching allows multiple cache breakpoints per request. A breakpoint is a spot marked with a `cache_control` field. The components follow a set sequence that matters for caching: tools, then system prompt, then messages, with tools and the system prompt counting only when they are provided.